No detailed specification is needed before asking Claude to build a plugin, the group of files that teaches it a specific job. Claude gathers what is missing by asking about the user's workflow, tools, standards and approach to edge cases. A short opener like "I need a plugin for our customer success team" therefore works as a first message after selecting Customize > Plugins > Add > Create with Claude.